**Q: Uploaded my skill to Claude, but it never seems to kick in. What now?**

Start by enabling it in your skills list, which is the first step after uploading a custom skill, and confirm that code execution is enabled, because skills require it. Next, send several different prompts that ought to trigger the skill rather than judging from one attempt. Review Claude's thinking on those prompts to confirm whether it is loading the skill.

If Claude still isn't using the skill when you expect it to, revise the description field in skill.md and try again. Claude reads the description to determine when to invoke a skill, so that field is the one to iterate on. It can be up to 1,024 characters.